A developer hand-maintains a config file for a sports-statistics writing agent, with a long row of allowed guide models for each working model. Many rows look like duplicates.

They are. For the advisor tool (beta, type `advisor_20260301`), where an executor model consults an advisor model, several executors accept identical advisor sets:

- Claude Opus 5.6, Opus 5.5, Opus 5, Fable 5 and Mythos 5 share 9 advisors: Mythos and Fable 5.2, 5.1 and 5, plus Opus 5.6, 5.5 and 5.
- Claude Opus 4.8 and Opus 4.7 share 13: those 9 plus Opus 4.8, Opus 4.7, Sonnet 5.6 and Sonnet 5.5.
- Claude Haiku 5.5 and Sonnet 5 share 15: those 13 plus Sonnet 5 and Haiku 5.5.

Three shared lists therefore cover nine executors. Switching executors within a group keeps the advisor valid, while a move between groups can trigger a `400 invalid_request_error`.